Because his CI runners are limited, Kofi told Claude "Run at most two threads at a time." He now wonders whether he has to repeat that tomorrow, and whether he can treat the number as guaranteed.

Kofi is using Projects in Claude Code, in public beta on Pro, Max, Ultra, Team, and Enterprise plans, where Claude runs each task as a thread. He doesn't need to repeat himself: Claude saves preferences stated in the project conversation to project memory on its own and follows them in later cloud threads. It is no guarantee, though. Such preferences are instructions Claude keeps to, not enforced settings, so a thread limit given this way isn't a hard cap.

When Kofi wants a preference worded exactly and applied to every thread from the start, he adds it to project instructions, the brief each new thread begins with.